`approval-paths` is a skill in the Wflow plugin for Claude. It designs, reviews, exports, bulk-edits, creates and copies approval paths in wflow.com, working through the wflow MCP. Approval paths are also called approval templates. The skill is organized into four branches. One of them, branch A, is guided design from scratch, and it ends in an Excel file of paths.